# Exercise: predict the hold

In an async tools loop on the Claude Messages API, a *hold* is the time the application leaves a `wait` call unanswered while slow tool work runs. This fragment follows Anthropic's Python example, with `MAX_WAIT_SECONDS = 600`:

```python
limit = 0
if all(call.name == "wait" for call in calls):
    timeouts = [call.input.get("timeout_seconds") for call in calls]
    limit = min([MAX_WAIT_SECONDS, *(t for t in timeouts if isinstance(t, int))])
late_results = take_finished(limit)
```

`take_finished(seconds)` runs `futures.wait(running.values(), timeout=seconds, return_when=futures.FIRST_COMPLETED)` over a dict of futures keyed by `tool_use` id. It then removes each `done()` future and builds its final `tool_result`.

**Part 1.** Give `limit` for each response.

| Calls in the response | Answer |
| --- | --- |
| `wait` with `timeout_seconds` 45 | 45 |
| `wait` with `timeout_seconds` 900 | 600 |
| `wait` with no input | 600 |
| `wait` with the string `"45"` | 600, because non-integers are ignored |
| `wait` plus `run_tests` | 0: finished calls are collected without blocking, and both calls are answered now |

**Part 2.** An error is raised during the hold. Is a call left unanswered in `messages`?
No. A response with tool calls is appended only after the hold ends.

**Part 3.** In the last row, starting `run_tests` raises an exception. What should happen?
A `try`/`except` around each non-`wait` call's first result turns it into a `tool_result` with `"status": "failed"` and the error's type and message. An escaping exception would discard Claude's response and the `late_results` already gathered. An unrecognized name fails the same way, with "Unknown tool: {name}".

**Part 4.** Which responses are never stored?
Empty ones, and those whose `stop_reason` is neither `tool_use` nor `end_turn`. `max_tokens` is an example, since it can cut a tool call short. The example loop ends on such a stop reason.